After a long test run of his team's support-ticket tools, Ravi watched the results scroll past in his terminal. His manager now wants a copy to read before Monday's meeting.

Ravi ran `scripts/evaluation.py`, the harness that the mcp-builder skill in Anthropic's anthropics/skills repository provides for testing MCP servers, which give tools to a language model. By default the script prints its report to stdout, the terminal's standard output, which is why he saw it on screen. The `-o`/`--output` option names a file to save the report to instead:

```bash
python scripts/evaluation.py \
  -t stdio \
  -c python \
  -a my_server.py \
  -o evaluation_report.md \
  evaluation.xml
```

With this command the report goes into `evaluation_report.md`, which Ravi can pass along. It holds the summary statistics and the per-task results.